Tomás is setting up a new laptop for a robotics club. He pastes the Claude Code install command, and the terminal complains about an angle bracket:

```bash
curl -fsSL https://claude.ai/install.sh | bash
```

The message reads `syntax error near unexpected token '<'`. It means that the install script URL returned HTML, the markup of a web page, where a script was expected.

Each shell words this problem differently. During a Claude Code install, all of these point to the same cause:

- `syntax error near unexpected token '<'`
- `< was unexpected at this time` in CMD
- `The term 'System.Xml.XmlDocument' is not recognized`
- `Invoke-Expression` or `iex` parse errors that quote HTML tags or CSS
- `ParserError` with `ParseException`

Whichever one Tomás or a club member on Windows sees, the thing to investigate is why HTML came back in place of the install script.